The advisor tool is an Anthropic-provided server tool on the Claude API, so it executes on Anthropic's infrastructure and not in the developer's application. Its `type` string is `advisor_20260301`. Unlike web search, web fetch, code execution and tool search, which need no header, the advisor tool requires the beta header `advisor-tool-2026-03-01` on the request.